**I finally have the competitor comparison the way I like it in Claude Cowork. Can I keep this setup for next time?**

Save it as a skill of your own. First tell Claude your rules for the task, such as which deck template to follow and which columns belong in the matrix. Then send this prompt:

```text
Make what we've done in this task so far into a skill called /competitor-comparison.
```

Review the skill that Claude produces, and save it yourself if Claude hasn't already done so. The conversation takes a few minutes, and from then on `/competitor-comparison` runs with your standards.